A check, a person, or nothing at all can stand behind the result of a security control on the claude.ai Security posture page. Where a check decides, as with `sso_enabled`, the control is called automatic, and an attestation in effect (a statement that someone recorded) takes the check's place. Where a person decides, as with `oauth_conditional_access`, it is called manual. Where nothing decides, as with `allowed_invite_domains`, the control appears in the report unrated and is called information-only.